# How to encrypt the MCP Inspector's secrets file

When the MCP Inspector uses its file secret store, encryption is off until you supply a key. These steps turn it on.

**1. Find the file.** The path in `MCP_INSPECTOR_SECRET_FILE` wins if it is set. Next comes `secrets.json` inside `MCP_STORAGE_DIR`, if that variable is set. With neither, the file is `~/.mcp-inspector/secrets.json`, which is next to the storage directory `~/.mcp-inspector/storage` and not within it.

**2. Generate a key.** Do not pick a passphrase yourself. Store the key apart from the secrets file, from its backups and from any repository.

```bash
mkdir -p ~/.config/mcp-inspector
(umask 077 && openssl rand -base64 32 > ~/.config/mcp-inspector/secret-key)
```

**3. Hand the key to the Inspector.**

```bash
export MCP_INSPECTOR_SECRET_KEY_FILE=~/.config/mcp-inspector/secret-key
mcp-inspector
```

The key-file variable is preferred. `MCP_INSPECTOR_SECRET_KEY` accepts the passphrase itself, and setting both variables (with a non-blank `MCP_INSPECTOR_SECRET_KEY`) is an error.

**4. Let the next write convert the file.** An existing plaintext file is upgraded in place, so adding a key late is safe. The cipher is AES-256-GCM, and scrypt stretches the passphrase against a random salt that is regenerated for every write.

**5. Keep the key unchanged.** If the key is lost or replaced, the file stops decrypting, reads as empty, and the Inspector declines to overwrite it. The two ways out are restoring the original key, or deleting the file and entering the values again.

Encryption does not remove the exposure, since secrets on disk carry moderate risk even when encrypted. To avoid the disk altogether, set `MCP_INSPECTOR_SECRET_STORE=memory` and re-enter secrets every session.